**I'm new to banking and keep seeing "CIM" everywhere. What does CIM Builder in Claude's Investment Banking plugin actually produce?**

CIM stands for Confidential Information Memorandum, and CIM Builder is the use of the Investment Banking plugin for Claude that drafts one. The plugin's Claude marketplace listing gives this sample prompt for it: "Draft a Confidential Information Memorandum for a mid-market healthcare company". That prompt names the document to draft and describes the company by size and sector. CIM Builder is the first of four example uses on the listing, ahead of Strip Profile, Merger Model and Buyer List, in a plugin meant for building deal materials, strip profiles, pitch decks and merger models.